Tomás administers AWS for an architecture studio and wants the master drawings folder to stay unchanged while an agent consults it. A colleague set the folder to read-only in the session request and considered the job done. In Claude Managed Agents on Amazon Bedrock (beta API), the `mount_as` value of an `s3_mount` resource is only the starting mode. Code in the sandbox may be able to mount the folder again in the other mode, and it can call S3 directly as the execution role of the sandbox that `environment_id` names.

That execution role differs from the one in `execution_identity`, which is the IAM role the session runs as, so tightening `execution_identity` targets the wrong role. To keep the drawings read-only, Tomás gives the sandbox's execution role no write access to the folder. It must still be able to list and read it.